**README section: using this repository with Claude Managed Agents**

Several teams mount this repository into Claude Managed Agents sessions (beta). These notes are for contributors and for anyone who writes the calling code.

*For contributors.* Agent skills live in `.claude/skills` at the repository root, and that directory is loaded when a session mounts the repository. Each session discovers skills a single time, using the state checked out when it starts. A skill change that you push while a session is running does not reach that session's discovered skills.

*For callers: choosing a revision.* A session checks out our default branch unless the `github_repository` resource says otherwise through `checkout`. To try skills that are still on a feature branch, name the branch. The example uses Python field names:

```python
resource = {
    "type": "github_repository",
    "url": "https://github.com/org/repo",
    "checkout": {"type": "branch", "name": "new-skills"},
}
```

To fix the session to one exact revision, use `{"type": "commit", "sha": "..."}` with the commit's SHA instead.

*For callers: the remaining fields.* Only `type` and `url` are required. Besides `checkout`, you may set `authorization_token` and `mount_path`. The table gives the spellings in other SDKs:

| Field | Java, PHP | C# | Go |
| --- | --- | --- | --- |
| `type` | `type` | `Type` | `Type` |
| `url` | `url` | `Url` | `URL` |
| `authorization_token` | `authorizationToken` | `AuthorizationToken` | `AuthorizationToken` |
| `mount_path` | `mountPath` | `MountPath` | `MountPath` |
| `checkout` | `checkout` | `Checkout` | `Checkout` |

The example omits `mount_path`, so the clone appears at `/workspace/repo`, following the default pattern `/workspace/<repo-name>`.